**Self-check quiz: what follows the tool results in a Claude agent loop?**

These questions concern the Claude Messages API. "Turn-scoped" means a `role: "system"` message with `clear_at: "next_user_message"`, a beta feature requiring the `mid-conversation-system-clear-at-2026-08-21` header.

**1.** A history runs: user, assistant, tool results, turn-scoped reminder, assistant, tool results, turn-scoped reminder, turn-scoped notice. Which system texts does the model receive?
*Answer:* The last two, in their array order. The first reminder was cleared (its text no longer delivered) once the second tool-result message appeared.

**2.** Where does the cache breakpoint belong in that history?
*Answer:* Put `cache_control: {"type": "ephemeral"}` on the final `tool_result` block in the user message just before the two system messages.

**3.** The second assistant turn holds a thinking block, and the model has preserved thinking. May the cleared reminder be dropped?
*Answer:* No. Keeping it leaves the conversation before that thinking block unchanged, which is what keeps later thinking blocks valid.

**4.** The agent runs on Claude Haiku 5.5, and the user types a request mid-loop. Is a system message after the tool result a good carrier?
*Answer:* No. Claude Haiku 5.5 and Claude Sonnet 5.5 are trained against prompt injection through tool results and might ignore that message as untrusted.

**5.** What replaces it on those two models?
*Answer:* A `text` block in the same `user` message, placed after the last `tool_result`, for example `{"type": "text", "text": "Also update the changelog before you finish."}`.

**6.** Can an application reminder be added to that `text` block to save a message?
*Answer:* Never. The notice goes in a system message after the `user` message, separate from the user's words.